Rosalind runs engineering for a furniture retailer's help desk. Her team wants to add history-shrinking logic to its ticket agent, but nobody has measured how quickly the conversation grows.

The Claude Cookbook tutorial "Automatic context compaction" (November 24, 2025) starts with that measurement. It runs an AI customer service agent on `claude-sonnet-4-6` through a queue of 5 support tickets using the Anthropic Python SDK's beta tool runner, the helper that loops through Claude's tool calls. The run leaves out `compaction_control`, the parameter that replaces the history with a summary once token usage passes a threshold. This baseline shows how context grows when nothing is compressed.

Rosalind can do the same: run her queue without `compaction_control`, log tokens per turn, and compare later. She needs Python 3.11 or higher and Anthropic SDK 0.74.1 or later. For Opus 4.6, server-side compaction is recommended instead.